`auto_raise`, the read-only field for the automatic raise on a Claude Enterprise member's per-user spend limit, becomes `null` when the limit is set to a different amount before Anthropic reverts it. That holds whether the change is made through the Claude API or in claude.ai. The raise then ends for good and the limit is not reverted, even if a later write sets the raised amount again. Setting the same amount leaves the raise in place, and the revert still happens. A later period's automatic approval can start a new raise on the same limit. The field appears in the beta endpoint `GET /v1/organizations/spend_limits`.